**Before I open a pull request on the Anthropic Python SDK: my code ends up under Apache 2.0, correct?**

Correct. The CONTRIBUTING.md of the anthropics/anthropic-sdk-python repository states: "By contributing to this repository, you agree that your contributions are licensed under the Apache License, Version 2.0". The agreement comes with the act of contributing. The contributing guide points to the repository's LICENSE file for the terms. The project's README also lists Apache License, Version 2.0 as the license of the Anthropic SDK for Python, while versions released and third-party contributions merged before the change from the MIT License remain under MIT.